Extended thinking is a form of thinking in the Claude API that uses a fixed token budget for Claude's reasoning. It is deprecated, and it belongs to earlier Claude models. Adaptive thinking, set with `{"type": "adaptive"}` in the `thinking` parameter, works differently: the amount of thinking adapts to each request.